One type of Claude Developer API key has no person or service account behind it. It is confined to the workspace it was made in, and archiving that workspace ends it. This is the workspace key, and it is legacy. Personal and service account keys differ by being bound to an owner's identity and can't last longer than that owner, and they are the types to pick when you build something new.